Marta runs the website for a small chain of bakeries and has been asked to show every shop on a map, let customers search for the nearest one and give them directions. She knows web development, but she has never worked with maps or coordinates, and she is unsure where to begin with credentials.

The Amazon Location Service plugin, listed in the Claude plugin marketplace on claude.com, is aimed at this kind of job. It guides developers through adding maps, places search, geocoding (turning addresses into coordinates), routing and other geospatial features to applications with Amazon Location Service. Its guidance also extends to authentication setup, SDK integration and best practices. With the plugin installed, Marta can ask Claude, "Add an interactive map to my web app using Amazon Location Service".